**The Claude 4 Invite Sweepstakes: An Overview**

The Claude 4 Invite Sweepstakes was a referral promotion that Anthropic, PBC ran in 2025 for people with a Claude.ai account. A sweepstakes awards prizes by random drawing, and this one required no purchase to enter or to win. The entry period opened on May 22, 2025 at 9am ET and closed on June 4, 2025 at 9am ET.

Entries came from inviting other people to Claude. A participant logged into their Claude.ai account and opened https://claude.ai/invite, which showed a referral link unique to that participant. An invited person produced an entry only after doing two things: signing up for a first-time Claude.ai account through that link, and sending at least one message to Claude. Each unique person who did both added one entry to the sweepstakes pool for the referrer, and no user could have more than 100 entries.

Winners were chosen by chance. The Official Rules provided for Anthropic to hold a random drawing among all eligible entries received, selecting 5 winners every day for 10 days. The drawings were to begin on or about May 27, 2025, a date that fell inside the entry period.

Each prize was a four-month subscription to the Claude Max 5x Plan, valued at approximately $400. One person could win only one prize, and a winner could neither transfer it to someone else nor substitute something else for it. The Official Rules put the total prize value at approximately $40,000.